**Q: Our skills already live in our GitHub repo. Do I really have to upload each one before a Claude Managed Agents session can use it?**

No. Claude Managed Agents can load skills straight from a GitHub repository's codebase as an alternative to uploading them. Put the skills in the `.claude/skills` directory at the root of the repository, and they are discovered when the session starts. A session is one run of a saved agent configuration, with its own container as a workspace.

Two details define the behavior. The location is the root-level `.claude/skills` directory, so that is where the skill files belong. The timing is session start, so the skills should be in the repository before you create the session that needs them.